**Why an EFS setup on Google Cloud begins outside the Claude Console**

Your Google Cloud organization's own rules can stop a Terraform file from creating resources or from granting access to outside accounts. Customer-owned storage in Enterprise Frontier Safeguards (beta) depends on both actions, since it keeps a workspace's Sealed Safety Data in a bucket in your cloud account and Anthropic has to reach that bucket. For that reason, setup on Google Cloud Storage opens with a review of your organization policies, done before you create and test the bucket.